A freelance programmer is passing a client a copy of a video library. An earlier author attached an exception he would rather drop, and he wants to attach a different exception to a file he wrote himself. The library is under the GNU General Public License v3.0, reproduced for FFmpeg 7.0.2 in THIRD_PARTY_NOTICES.md of the anthropics/skills repository.

Section 7 allows both moves. Such exceptions are "additional permissions", terms that make exceptions from one or more of the License's conditions. When he conveys a copy of a covered work, he may at his option remove any additional permissions from that copy, or from any part of it. He may also place additional permissions on material that he added to the covered work, as long as he has or can give appropriate copyright permission for that material.